SQL injection risks, cross-site scripting (XSS) vulnerabilities, flaws in authentication and authorization, insecure data handling, and vulnerabilities in dependencies are common vulnerability patterns that Claude Code can look for from the terminal. The check is driven by a specialized prompt focused on security. According to Anthropic's announcement of August 6, 2025, that prompt is used when a developer runs this Claude Code command:

```
/security-review
```